A teacher hired by a US K-12 district after its account migration still ends up in the district's Claude for Teachers organization. The 30-day migration window addresses Claude accounts that already exist on the domain. Someone who arrives afterward goes straight into the organization by signing in through single sign-on, known as SSO.